**Articulate plugin for Claude: which tools does it include?**

The Articulate plugin for Claude provides two tools, named `generate_course_outline` and `list_courses`. Their names line up with the two key use cases on the plugin's Claude marketplace listing, which are creating a training outline and listing trainings. The plugin connects Claude to Articulate for building interactive training: you describe a training, review the outline created in Articulate, and then generate the full content. It also lets you search and browse the courses you already have.